**Code review: pushing custom tool results in the PHP tool runner**

*Context:* this change uses the beta tool runner in the Claude PHP SDK, which normally runs tools and appends their results automatically. The author wants `cache_control` on each result for prompt caching. `$runner` comes from `$client->beta->messages->toolRunner(...)`, and `$searchDocuments` is the registered tool.

*Submitted ending of the loop body:*

```php
$runner->pushMessages(
    ['role' => 'user', 'content' => $toolResults],
);
```

**Comment 1: the approach is right.** PHP exposes no callback for changing the auto-generated `tool_result` block, so building the result yourself and pushing it is the way to add the field.

**Comment 2: push two messages.** `pushMessages()` flags the state as mutated, and the runner then skips its automatic append for the turn. Pass the assistant message first, followed by the user message that holds the results.

**Comment 3: guard the call.** The submitted code pushes on every turn. Call `pushMessages()` only when there are tool results. When Claude made no tool call, the state should stay untouched so that the loop exits.

*Revised loop:*

```php
foreach ($runner as $message) {
    $toolResults = [];
    foreach ($message->content as $block) {
        if ($block instanceof \Anthropic\Beta\Messages\BetaToolUseBlock) {
            $toolResults[] = [
                'type' => 'tool_result',
                'tool_use_id' => $block->id,
                'content' => $searchDocuments->run($block->input),
                'cache_control' => ['type' => 'ephemeral'],
            ];
        }
    }

    if ($toolResults !== []) {
        $runner->pushMessages(
            ['role' => 'assistant', 'content' => $message->content],
            ['role' => 'user', 'content' => $toolResults],
        );
    }
}
```

Each `BetaToolUseBlock`, the block in which Claude requests a tool, produces one result. Its `id` fills `tool_use_id`, and its `input` is passed to the tool's `run` method.